**Q: I read `endpoint_url` from the `anthropic_telemetry_destinations` Terraform data source and there's no `/v1/traces` on the end. My understanding is that it's only the base URL and the path gets added later. Correct?**

Correct. In the Anthropic Terraform provider, an item's `endpoint_url` is the base URL of the destination's OTLP/HTTP endpoint, returned exactly as it was registered. When the API delivers data, it appends the path for that signal, such as `/v1/traces`.

One exception applies: the API doesn't append the path when `traces.endpoint_url` is set. That nested attribute holds the full URL that the API posts traces to, and it is `null` if the destination doesn't have one. Check both attributes to learn where traces are sent.